# Design note: a Claude Code subagent that keeps its own notes

**Goal.** The team wants a reviewing subagent in Claude Code that retains notes about the project.

**Definition.** A Markdown file in `.claude/agents/` defines a subagent when it has `name` and `description` frontmatter. The subagent gets its own system prompt and tool access, can optionally have its own model, and runs in its own context window whether a person or Claude invokes it.

```markdown
---
name: reviewer
description: Reviews changes in this repository
memory: project
---
```

**Memory.** The line `memory: project` gives the subagent a dedicated directory under `.claude/agent-memory/`, provided that auto memory, the notes Claude saves across sessions, is on. The subagent reads and writes `.claude/agent-memory/reviewer/MEMORY.md`, which is distinct from the main session's auto memory in `~/.claude/projects/`.

**Size limit.** `MEMORY.md` is an index of saved notes, and the subagent creates and updates it without our involvement. When the subagent runs, its system prompt receives only the first 200 lines of the file, with a cap of 25KB.

**Isolation.** If we later run the subagent with `isolation: worktree`, it will work in a git worktree, a fresh checkout that lacks untracked files like `.env`. Claude Code reads `.worktreeinclude` at that point, as it does for `--worktree` and the `EnterWorktree` tool. The file lists, in `.gitignore` syntax, what to copy from the main repository, and a file is copied only if it matches a pattern and is gitignored too.